# Troubleshooting: a cross-session message was dropped in Claude Code

**Symptom**

```text
Cross-session message was dropped at the recipient session's inbox (recipient: uds:/tmp/cc-socks/13605.sock) and not delivered — its queue of undelivered peer messages was full. Claude was told not to resend right away.
```

**Meaning**

A cross-session message is one that Claude sends from one Claude Code session to another of your sessions. Here the target was a session on the same machine, and its inbox threw the message away before the Claude in that session read it. The recipient is named in parentheses, and a reason follows the dash if the recipient supplied one. Several drops can share a single line, which then opens in the plural: `Cross-session messages (12) were dropped`.

**Reasons** (one or more can appear)

| Text after the dash | Cause |
| :- | :- |
| `its queue of undelivered peer messages was full` | The recipient already held as many undelivered messages from other sessions as its queue allows. |
| `you sent faster than that session accepts` | Messages arrived faster than the recipient takes them from one sender. |
| `it repeated your previous message` | The text matched one sent to this recipient shortly before. |
| `a relay loop between sessions was cut` | The message extended a long chain of replies that can be cut off, such as one including a session beyond this machine. |

**Fix**

Treat the dropped content as unseen. Claude Code gives Claude the same instruction, and tells it to fold whatever still matters into one later message and not to resend immediately. When your sessions trade frequent updates, ask Claude for fewer and larger messages, for example a single report once a session has finished its work.

**Version note**

Before v2.1.238, the sending session received no report at all when the recipient's inbox discarded a message.